Deloitte's 2026 State of AI in the Life Sciences and Healthcare Industry report measured both the appetite for agentic AI and the readiness to adopt it. It found that 72 percent of healthcare and life sciences companies planned to deploy agentic AI in the next two years, while only 34 percent felt highly prepared to adopt it. Anthropic cites these Deloitte figures in its Enterprise AI Transformation Guide for Life Sciences.